Teams that move from one LLM agent to several frequently split the work the wrong way, Anthropic reported on January 23, 2026, and the resulting coordination overhead cancels what the extra agents were meant to add. For that reason, "Building multi-agent systems: When and how to use them" ranks the division of work above every other design decision in a multi-agent architecture. The approach it recommends assigns tasks by asking what context each piece requires instead of what kind of work it is, and it calls that approach context-centric decomposition.